**Deciding when the standard Idira SWA federation setup needs changes**

Workload Identity Federation lets a workload call the Claude API with a JWT-SVID, a short-lived token from Idira Secure Workload Access (SWA) that carries its SPIFFE ID. You register a federation issuer for the SWA trust domain and a federation rule whose `subject_prefix` selects workloads. These questions show what to adjust.

**Do you run more than one trust domain?** Create a separate federation issuer for each. Issuer URLs and signing keys are specific to a trust domain.

**Can Anthropic reach the issuer?** If the issuer is public, `discovery` mode is available. If Anthropic can't reach it, pick another JWKS source mode, meaning another way to give Anthropic your public keys.

**Does the SPIFFE ID contain a pod or container name?**

- When the name is the final part, substitute `*` for it, for example `spiffe://prod.example.com/k8s-nodegroup/ns/my-namespace/sa/my-service-account/*`. The `/` ahead of the `*` matters. Any ID starting with the prefix gains access, so dropping it lets in `my-service-account-2` as well.
- When other parts follow the name, place the `*` where the name occurs, and add a `condition` to verify what comes after.

**Is the test call really testing federation?** A reply from Claude is not sufficient evidence. Look for the exchange on the Claude Console's **Authentication events** tab. If none is there, a different credential was picked up by the SDK, so unset `ANTHROPIC_API_KEY` and `ANTHROPIC_AUTH_TOKEN` before running the test again.